Several quick questions about one large document, sent to `claude-opus-5-6` within a few minutes, fit a system prompt cached for the standard 5-minute lifetime. To mark that prompt explicitly in TypeScript, a developer wraps it in a text block inside a `system` array and gives the block a `cache_control` value without a `ttl`. On the Claude API this is manual cache control with the default time-to-live.

```typescript
const response = await client.messages.create({
  model: "claude-opus-5-6",
  max_tokens: 16000,
  system: [{ type: "text", text: "You are an expert on this large document...", cache_control: { type: "ephemeral" } }],
  messages: [{ role: "user", content: "Summarize the key points" }],
});
```